**Checking my understanding of the plugin-dev slash command examples: the ones taking a sentence of free text use `$ARGUMENTS`, and the one pointing at a file uses `@$1`. Right?**

Yes, that is how these three simple examples in the command-development skill of Anthropic's plugin-dev plugin are written. `/quick-fix` and `/research` accept a free-text description, as in `/research error handling in async operations`, and both use `$ARGUMENTS`. `/explain` instead takes `$1`, its first positional argument, and puts the `@` file-reference syntax in front of it. The opening lines of the three command bodies, in that order, are:

```markdown
Quickly fix: $ARGUMENTS
```

```markdown
Research best practices for: $ARGUMENTS
```

```markdown
Explain @$1 in detail
```

A typical call for the third is `/explain src/utils/cache.ts`.